Standardized summaries are a capability of Claude in legal work: the model can produce structured summaries that follow a format decided in advance. Because every summary has the same shape, legal professionals can grasp the key points of different documents quickly. The fixed structure improves readability, simplifies comparing one document against another, and helps readers understand complex legal language or technical jargon.